**Our Lambda code gives the Anthropic Python SDK a function that calls STS. On EKS the identity token is just a file on disk. What goes in `identity_token_provider` there?**

Use `IdentityTokenFile`, imported from `anthropic`. It wraps the path of the projected service-account token, for example `/var/run/secrets/anthropic.com/token`, exposed in the Pod spec as `ANTHROPIC_IDENTITY_TOKEN_FILE`. It goes into `WorkloadIdentityCredentials`, the Workload Identity Federation credentials object, which you pass to the client:

```python
import os

import anthropic
from anthropic import IdentityTokenFile, WorkloadIdentityCredentials

client = anthropic.Anthropic(
    credentials=WorkloadIdentityCredentials(
        identity_token_provider=IdentityTokenFile(
            os.environ["ANTHROPIC_IDENTITY_TOKEN_FILE"]
        ),
        federation_rule_id=os.environ["ANTHROPIC_FEDERATION_RULE_ID"],
        organization_id=os.environ["ANTHROPIC_ORGANIZATION_ID"],
        service_account_id=os.environ["ANTHROPIC_SERVICE_ACCOUNT_ID"],
        workspace_id=os.environ.get("ANTHROPIC_WORKSPACE_ID"),
    ),
)
```

The SDK gets the token from that file and handles both the exchange and the refresh. This file-based path works only inside a pod.